Three paralegals in a corporate legal department have started producing research memos with Claude. Some memos go out unchecked, and nobody can say afterward which drafts involved AI. The department's operations manager wants a written process.

Anthropic suggests that legal teams using Claude plan three things. The first is how a lawyer stays in the loop, visibly directing the work so that Claude's output is the attorney's draft rather than a substitute for advice. The second is how output gets verified against primary sources. The third is how the team documents its AI use.

The manager could assign each memo a supervising attorney, require that cited authorities be read in the original, and record where Claude helped. Those mechanics are the team's own design. Anthropic's suggestion is not legal advice, and the right practice depends on jurisdiction, clients and matters.